**Extending the Retriever with new indexes**

The `Retriever` in the multi-index RAG (retrieval-augmented generation) pipeline from the Claude Academy course on Claude with Google Cloud's Vertex AI is modular and extensible. Each index is implemented independently with the same API. A new search method can be added by implementing `search()` and `add_document()`, and the `Retriever` automatically incorporates its results into the final ranking. A third index might specialize in named entity recognition or handle specific document types. The Python calls that every index must support are:

```python
index.add_document(document)
index.search(query_text, k)
```